**I'm a backend developer and my manager wants Claude inside our support chatbot. Is the Claude Academy API course meant for someone like me, or is it for researchers?**

You are the intended audience. "Building with the Claude API" on Claude Academy is aimed at software engineers who need to integrate Claude into production applications. Chatbots are one of the application types it names, alongside automation tools and AI-powered features, and it covers the implementation patterns that such projects need. For a support chatbot, that includes multi-turn conversations, system prompts and tool calling. The course is marked as retiring soon, so factor that in when you schedule it.